**Q: We have two products. One is a research tool where finding the right passage is everything, and the other is a chat widget on a tight budget. Same Voyage AI model for both?**

Pick separately. For the research tool, `voyage-4-large` gives Voyage AI's best general-purpose and multilingual retrieval quality. For the widget, `voyage-4-lite` is the embedding model optimized for latency and cost. If a product falls between those needs, `voyage-4` balances quality and efficiency.

The `-lite` suffix means the same thing for rerankers, the models that sort documents by relevance to a query. Should the widget rerank its results, `rerank-3-lite` is the one optimized for latency and cost. All of these are Voyage AI by MongoDB models, because Anthropic has no embedding model of its own.